**Q: First time using Claude's GitHub integration. My plan is to load the whole repo, ask one big question, and ship whatever it recommends. Good approach?**

Three adjustments will serve you better. Begin with a small subset of the codebase, which lets you get familiar with how Claude interprets and discusses your code. Then iterate: if the first response doesn't fully address your question, ask a follow-up or request clarification instead of stopping there.

Finally, combine the output with human expertise. Treat Claude's insights as a starting point for further investigation and for discussion with your team, and review Claude's work before you act on it.